**Q: Where can an admin read about monitoring Cowork and how the desktop product is secured?**

Anthropic has a reference guide for each topic. The "Cowork monitoring reference" is the guide for monitoring Claude Cowork, and "Claude Cowork Desktop Security Architecture" is the guide to the security architecture of Cowork on the desktop. An administrator planning oversight would start with the first, while someone reviewing the desktop security design would open the second. Claude Academy lists both among the references on its "Set up and govern Cowork" page for rollout teams.